# Checklist for writing a refusal fallback list

Use this list before shipping the beta client-side refusal fallback middleware from the Claude SDKs. An *entry* describes one retry: the model to call and any request fields to change.

1. **The list lives on the middleware.** Entries look like those of the `fallbacks` request parameter and run in order, but the parameter itself must stay off the request, or the SDK raises an error before sending. An empty list disables the middleware.
2. **Each model's billing is understood.** No limit applies to the list's length, and any model may appear. Only the permitted fallback models earn a credit; any other model answers at its normal price.
3. **Every entry is complete on its own.** Each retry begins with the original request. A change made in the first entry is absent from the second unless you repeat it.
4. **`null` and omission are used deliberately.** A value overrides the request's value, `null` deletes the field, and a missing field inherits from the request. Inside `output_config`, the same logic runs subfield by subfield.
5. **Effort and `speed` suit the target model.** The middleware makes no correction for them. An effort level or `speed` that the fallback model doesn't support produces that model's 400 error, so set them on the entry.
6. **Streaming limits are known.** On streams, the TypeScript, C#, Java and Ruby SDKs apply only an entry's `model` and `speed`.

These two entries both drop `speed`, and the second has to say so again:

```json
[
  {"model": "<first-fallback-model>", "speed": null},
  {"model": "<second-fallback-model>", "speed": null}
]
```